**What's the `?->` doing in the error-handling snippet I inherited for Claude? Can I simplify it to `echo $e->type`?**

Leave it as written, because it matches the Anthropic PHP SDK's pattern for classifying a Claude API error. The call is wrapped in `try`, the `catch` names `\Anthropic\Core\Exceptions\APIStatusException`, and the error type's string is read from `value`:

```php
try {
    $client->messages->create(...);
} catch (\Anthropic\Core\Exceptions\APIStatusException $e) {
    echo $e->type?->value;
}
```

`$e->type` is the property for programmatic classification, and `value` holds the text you want, such as `"rate_limit_error"` or `"overloaded_error"`. The `?->` is PHP's nullsafe operator: if `type` is null, the expression evaluates to null, so your `catch` block can read it safely either way.